Anthropic's case study on Presien, a company that detects safety hazards on heavy machinery, frames the problem with two figures. It states that construction and mining sites generate massive amounts of data but that less than 5% of it is ever acted on. It also cites an estimate from the U.S. Bureau of Labor Statistics that every 104 minutes a worker in the U.S. dies from a preventable injury.